Explicit block-level breakpoints give fine-grained control in Claude's prompt caching: you place `cache_control` directly on individual content blocks to mark separate cacheable prefix sections. They fit prompts whose sections change at different frequencies and need to be cached separately. The marker looks like this:

```json
"cache_control": {"type": "ephemeral"}
```

For a multi-turn conversation, the recommended starting point is instead automatic caching, where one top-level `cache_control` field lets the system manage breakpoints for you.